**Claude Ship Admin** is assigned on the Enterprise plan through a role, so that a member can manage Claude Ship's GitHub pull request agents. An Owner first adds a role in Organization settings > Roles, sets **Claude Ship Admin** to **Can manage** under **Admin permissions**, leaves on under **Capabilities** only the features the member uses in their own work, and saves. Next, in **Groups**, the Owner adds a group with that role and the member. Last, the member's role is set to **Custom** in **Members**, or in the identity provider if it manages roles. The member loses their built-in role, such as User or Admin.